Customers of a résumé-polishing product pay a flat fee per batch, so its developer needs a ceiling on what a single batch costs in model requests. Right now he watches a dashboard and intervenes manually.

A session budget fits. His agent uses dynamic workflows, the beta feature of self-hosted Claude Managed Agents in which an agent's script starts many agents in a background workflow run. To limit the cost, the client sets a budget on each session whose agent has workflows. The amount is in cents, so "500" means $5.

The budget isn't an exact cutoff. When the session reaches it, each running agent still finishes its current model request. A run can therefore spend several times a small budget, and he should allow for that when pricing a batch.